Putting the Model Context Protocol (MCP) contributor ladder into practice was planned as three changes: publishing the ladder at `docs/community/contributor-ladder.mdx`, placing issue templates for nominations under `.github/ISSUE_TEMPLATE/`, and revising the `MAINTAINERS.md` format so that it distinguishes between roles. These steps form the reference implementation of SEP-2148, the MCP Contributor Ladder proposal created on 2026-01-15.